**Who appears as the caller in Cloud Storage logs**

*Q: When Claude reads a bucket through a Claude Tag Google Cloud identity connection, what name shows up in the Cloud Storage audit log?*

That depends on the form of the connection. If it acts as a service account, the Cloud Storage entry shows the service account as the caller. If no service account is named, the entry shows the federated identity with the agent's full subject. An agent is Claude's identity in one Slack channel, and its subject starts with this prefix:

```text
wimse://identity.anthropic.com/org/<your organization ID>/agent/
```

To see the entry at all, enable Data Access audit logs for Cloud Storage before the request runs, since Google leaves them off by default.